**The memory store download step in `EnvironmentWorker`**

Downloading stores is the first memory task of `EnvironmentWorker`, the Python, TypeScript or Go SDK worker for self-hosted Claude Managed Agents environments. After it claims a work item whose session has memory stores attached, it copies each store into a directory under `/mnt/memory/` and authenticates with the work item's per-session `secret`. The directory name is derived from the store's name, so "User Preferences" becomes `/mnt/memory/user-preferences/`. No field sets this path. The `ant` CLI worker and the C#, Java, PHP, Ruby and Rust SDKs don't mount stores.